**How a model finds a skill's files in Agent Skills**

When the body of an Agent Skill mentions a relative path like `scripts/evaluate.py`, the model needs a base path to resolve it against. A model that activates skills by reading files also has to know where each `SKILL.md` file sits. One field in the skill catalog, the list of skills shown to the model, covers both needs: `location`. An agent developer may drop it only if the agent's dedicated activation tool already reports the skill directory path in its result, and should keep it in the catalog otherwise.